After the Claude API rejects a request with status 429, a client has to decide how long to pause. The response can supply that figure, expressed in seconds, so a value of 30 means waiting 30 seconds before sending again. It is found in the `retry-after` header. A 429 triggered by the monthly spend cap of the usage tier comes without this header.